**Why run length decides whether context management pays on Claude Sonnet 5**

An agent's prompt grows as tool results accumulate. Context lifecycle levers act on that growing prompt, and Anthropic measured three of them: context editing, which clears tokens while keeping recent tool uses; compaction, which fires when input reaches a set token count; and a prune, which rewrites oversized search results.

The test took place on August 19, 2026, on Claude Sonnet 5. It used an agent job that triages 20 issues and a long variant of that job. Each setting ran three times, and thinking stayed at the model's default. The baseline already had prompt caching and input trimming (image resizing and tool search) switched on, and every comparison added exactly one lever. Any change under 10% counted as no change.

That baseline was cheap to begin with. On the 20-issue job it cost $0.42 USD a run, against $3.36 USD with caching off, a saving of 88% before any lifecycle lever was tried.

On the short job, nothing improved on that figure. Context editing raised the cost by 73%. Compaction ran a single time near the end of each run and cost 7% less, which falls under the 10% cutoff. The prune changed nothing, because no search result was longer than its 2,000-character threshold.

The long job, at $1.09 USD a run with no lever, gave a different ranking. The prune brought the cost down 39% and compaction brought it down 32%. Context editing cost 4% more, which counts as no change.

Across the two jobs, compaction went from no change to a clear saving, the prune went from idle to the largest saving, and context editing saved money on neither. The context editing and compaction settings differed between the two jobs, so the contrast reflects those settings as well as run length.